**What is the `metrics` field on a hillclimb variant actually for, given that every example already has results?**

It is for summary-only metrics: numbers that exist for the variant as a whole and have no per-example rows behind them. In the `hillclimb/v2` `state.json`, `Variant.metrics` has the shape `{ [metric_id]: number }`:

```json
{ "id": "v3", "metrics": { "prompt_words": 412 } }
```

One rule limits it. Any metric that also appears in `examples[].results` is ignored in this map, because the report's UI derives those values from the rows. Use the map only for metric ids that the example results don't contain.